Overnight, a C# batch tool writes safety briefings for a climbing gym chain with non-streaming Claude calls and two backup models. One morning a briefing is missing, although no exception was logged.

The likely cause is that all three models declined. For non-streaming requests, the client-side refusal fallback middleware (beta), `BetaRefusalFallbackHandler` in C#, retries every refusal. It makes no difference whether the refusal carries a credit token, the token that the middleware forwards on a retry. The entries of the fallback list are tried in order, and once the list ends, the caller gets the last refusal unchanged.

That final refusal is a message, so the tool has to inspect it. After each call, it should check for `stop_reason: "refusal"` and flag the briefing for a person to write. Streaming follows different rules, and some streamed refusals without a token are returned without a retry.